**How quickly, and how big, to begin with an agent teammate**

A team that wants to add an AI agent to its daily work faces two early questions: when to begin and at what scale. The recommended answer is to begin soon while keeping the first effort small. That advice heads a checklist meant for the first two weeks, which appears in the Claude Academy course on building effective human-agent teams, alongside links for further study.